**Customizing a plugin skill such as /call-summary**

A plugin skill in Claude Cowork, such as `/call-summary` from the Sales plugin, is a starting point meant to be customized with your own practices and expertise. A few minutes of conversation is enough, and the skill runs with your standards from then on. An example prompt:

```
Make what we've done in this task so far into a skill, or edit the /call-summary skill with my feedback.
```